Marisol teaches chemistry and had chosen a particular effort level while typing lesson questions to Claude. Later she continues out loud while setting up lab benches, and she wonders whether her earlier choice still applies now that she is talking.

It may not. Claude's voice mode, the feature for spoken conversations in the Claude apps, can run at a different effort level from the one she picked in text chat. To check, Marisol taps or clicks the model selector while voice mode is active. If effort shows up there, she can change it on the spot. The option is conditional: adjusting effort this way is possible only when it appears in the model selector during the voice conversation.